An effort level set too high in Claude Code tells the model that the work being described is complex and difficult, and the model treats it that way. The results are more tokens than necessary, longer response times, and a pattern of overthinking or of identifying more tasks than were actually assigned. These effects may not be visible on every prompt or every task. Effort here means the setting for how many resources the model spends.